Create Plugin Version is the endpoint in the Claude platform's beta organization Plugins API that adds a version to an organization-owned Plugin. The caller uploads the new version's files in the request. Once added, that version becomes the one served to members, with one exception: if the Plugin's served version has been pinned, the upload does not take over as the served version.

```
POST /v1/organizations/plugins/{plugin_id}/versions
```